Port 443, an `https://` scheme, a publicly routable host, and a certificate that the public CA trust store validates: a server needs all four before Anthropic can call it for allow or deny verdicts. If the host sits in a private range, a loopback range, or a carrier-grade NAT range, the connection is refused when it is attempted. These are the hosting requirements for the AI security server behind Inference hooks, a Claude Enterprise feature.